**Scopes for Claude Desktop bootstrap PKCE mode**

The scope in bootstrap PKCE mode determines the audience (`aud`) of the OAuth access token, which Claude Desktop sends as the bearer to the bootstrap server, its HTTPS configuration endpoint. The server must accept that audience.

| Provider | Scope | `aud` |
| - | - | - |
| Microsoft Entra ID | `openid offline_access CLIENT_ID/.default` | client ID |
| Okta custom authorization server | `openid offline_access YOUR_API_SCOPE` | that server's audience |
| Generic OIDC | `openid offline_access` plus the API's resource scope | provider-specific |

`offline_access` gets the app a refresh token, so it can renew silently between launches.